`claude update` is the central step of the fix when Claude Code, Anthropic's terminal coding tool, doesn't offer the option to authenticate with your preferred Team or Enterprise account. The full sequence is:

1. Log out of the active session completely with `/logout`.
2. Run `claude update`.
3. Restart the terminal completely so that the change takes effect.
4. Run `claude` and select the correct account.